**A version mismatch after upgrading the SDK**

Petra maintains an internal automation service built on the SDK that is covered in Claude Code's release notes. After an upgrade in January 2026, her install step complains about the zod library, which her project still pins to a 3.x version. She is tempted to silence the complaint.

The cause is a raised requirement. A peer dependency is a package that a project supplies itself alongside the package that needs it. The SDK entries for Claude Code 2.1.0 (January 7, 2026) and 2.1.2 (January 9, 2026) both reported the same change: the minimum zod peer dependency became ^4.0.0.

Petra updates the zod range in her project's dependencies to match:

```json
"zod": "^4.0.0"
```

A 3.x version falls below that minimum, so upgrading zod is the step that satisfies the SDK's requirement.